The `path` of a memory in a Claude API memory store (beta) follows fixed structural rules. It starts with `/` and has 1 to 20 segments, the parts between slashes. A segment can't be empty, and it can't be `.` or `..`. The whole path is at most 1,024 bytes long, has a minimum length of 2, and matches the pattern `^(/[^/ ]+)+$`. The path `/projects/foo/notes.md` has three segments and meets these rules.